**Q: My teammate and I both get "Your organization has disabled API key authentication" in Claude Code, but the second half of our messages is different. Why?**

Claude Code (v2.1.169 or later) chooses the recovery hint that follows the `·` according to where your key came from, so two people in one organization can see different endings. There are five:

```text
Run /login to sign in with your claude.ai account
Unset ANTHROPIC_API_KEY to use your claude.ai account instead
Unset ANTHROPIC_API_KEY and run /login to sign in with your claude.ai account
Unset the apiKeyHelper setting and run /login to sign in with your claude.ai account
Sign in again with your claude.ai account
```

The underlying cause is identical in all five: a Console admin turned API key authentication off. Each of you should follow the hint in your own message.